**Confused: "List all schedule agents" shows up twice in the Zoom Workforce Management endpoint list. Duplicate row?**

They are two separate endpoints that share a summary. In the Workforce Management reference of the Zoom plugin from Anthropic's knowledge-work-plugins repository, the two entries differ in tag, path and operation ID:

```
GET /workforce-management/schedules/agents
GET /workforce-management/reports/schedules/agents
```

The first is the only endpoint under the Schedules tag, with the operation ID `listSchedules`. The second belongs to the Reports tag, sits under `/reports/`, and has the operation ID `listScheduleAgents`. Both carry the summary "List all schedule agents", so tell them apart by path or operation ID rather than by the summary text.